**How a weekday-morning run appears in a deployment object**

A report compiled every weekday morning is expressed, in Anthropic's example Managed Agents deployment, as the cron `expression` `"0 9 * * 1-5"` with the `timezone` `"America/Los_Angeles"` and `"type": "cron"`. Next to these values, `last_run_at` gives the timestamp of the latest run and `upcoming_runs_at` lists timestamps of coming runs. Together they make up the `schedule` field of the `BetaManagedAgentsDeployment` object, which the beta Claude API endpoint Unpause Deployment returns.